**Q: After switching Claude models, every click point in my app lands off target, with no errors anywhere. What broke?**

Check which image limits your conversion uses. It needs those of the model you actually called, since the wrong tier silently shifts every coordinate. Claude 4.7 and later allow 2576 px and 4784 visual tokens, while all other models allow 1568 px and 1568 tokens. A 1920x1080 screenshot is resized to 1456x819 on the latter but fits unchanged on Claude 4.7 and later.

The conversion clamps to the resized size, then scales (Python):

```python
def to_original(x, y, original_width, original_height, resized_width, resized_height):
    x = min(max(x, 0), resized_width)
    y = min(max(y, 0), resized_height)
    return x * original_width / resized_width, y * original_height / resized_height

to_original(364, 546, 1920, 1080, 1456, 819)  # (480.0, 720.0)
```